**How do I port a one-token multiple-choice call from Claude Opus 4.5 to Claude Opus 5.6?**

*Currently I prefill `The answer is (` as the last `assistant` message, set `max_tokens` to 1, and concatenate.*

Claude Opus 5.6 doesn't accept a prefill. Change the model, delete the `assistant` message, request only the letter in the system prompt, and raise `max_tokens` to cover the whole response, because thinking is always on for this model and counts toward that limit. With the Python SDK:

```python
import anthropic

message = anthropic.Anthropic().messages.create(
    model="claude-opus-5-6",
    max_tokens=1024,
    system="Reply with only the letter of the answer.",
    messages=[
        {
            "role": "user",
            "content": "What is Latin for ant? (A) Apoidea, (B) Rhopalocera, (C) Formicidae",
        },
    ],
)
print(next(block.text for block in message.content if block.type == "text"))
```

Read the letter from the `text` block, check it, and stop joining it to the old prefill.